An on-call operations engineer gets a question from a product manager: for the ticketing server their agent connects to, what setting covers that server's tools as a group? The agent is a Managed Agents agent on Amazon Bedrock, and the ticketing tools come from an MCP server.

She turns to the Anthropic Terraform provider (public beta) and its `anthropic_beta_bedrock_agent` data source. The relevant path is:

```
tools.mcp_toolset.default_config
```

It is the resolved default configuration for all tools from an MCP server. Two read-only attributes sit inside it: `enabled`, a Boolean, and `permission_policy`, the permission policy for tool execution, whose nested attributes are `always_allow`, `always_ask` and `auto`. She picks the toolset whose `mcp_server_name` matches the ticketing server and reports those two values. Entries for named tools appear in the neighboring `configs` list.